A backend developer named Tomás has two habits he would like to drop. He copies ticket data from an internal tracker into the chat by hand, and before every release he pastes the same long checklist prompt into Claude Code.

The two problems have different fixes in Claude Code. Giving Claude a new capability, such as querying the tracker, means adding a custom tool, and custom tools come from connecting an MCP server (MCP is the Model Context Protocol). The release checklist is a reusable prompt-based workflow, so Tomás should write it as a skill. A skill does not add a new entry to Claude's set of tools. It runs through the existing `Skill` tool. Tomás therefore connects an MCP server for the tracker and turns the checklist into a skill.